**Who remembers what the hiker already said?**

In a trail-planning app, every follow-up question makes the Python backend load the saved conversation, add the new turn and send everything back to Claude. That is how a Messages API agent loop works: you maintain the history array and pass it back on every turn.

Claude Managed Agents (beta, header `managed-agents-2026-04-01`) moves that job to the server. A session stores the history, and the backend exchanges events with it. A new question is one `user.message` event, sent while the session's event stream is open:

```python
client.beta.sessions.events.send(
    session.id,
    events=[{"type": "user.message", "content": [{"type": "text", "text": "Suggest a shorter loop trail."}]}],
)
```

No earlier turns appear in the call. Events come back through `client.beta.sessions.events.stream(session.id)`. The stored transcript persists until the developer deletes it.